**Q: I assumed the ad copy skill in Microsoft Ads Optimizer just writes headlines, so I'd need something else to check my landing pages. Is that right?**

Not quite, because the skill covers both jobs. The microsoft-ads-ad-copy skill, part of the Microsoft Ads Optimizer plugin that Automations.app lists in the Claude marketplace, drafts headlines and descriptions for Bing Search responsive ads. It also reviews landing pages on three points: message match, mobile usability and conversion clarity. The skill is one of the plugin's 11 read-only agent skills.